`onAICompanionFeatureCanNotBeTurnedOff` and `onHostUnsupportedStopNotesRequest` are two callbacks of `IMeetingAICompanionCtrlEvent` in the Zoom Meeting SDK for Windows. The first receives an `IList<AICompanionFeature>*` of the features that cannot be turned off, which the partner-built Zoom plugin in Anthropic's knowledge-work-plugins repository iterates with `GetCount()` and `GetItem(i)`. The second takes no arguments and signals that the host's client doesn't support stopping Notes.

```cpp
void onAICompanionFeatureCanNotBeTurnedOff(
    IList<AICompanionFeature>* features) override 
{
    if (features) {
        for (int i = 0; i < features->GetCount(); i++) {
            AICompanionFeature feature = features->GetItem(i);
        }
    }
}

void onHostUnsupportedStopNotesRequest() override {
    // Host's client doesn't support stopping Notes
}
```